After completing every onboarding exercise, an eager third-year student tells the clinic coordinator he is now cleared to take a client. Finishing the walkthrough does not mean that. The `/ramp` skill in the legal-clinic plugin of Anthropic's claude-for-legal repository lists this among the things it does not do: it does not certify the student as ready. `/ramp` is the semester onboarding, covering clinic procedures, the plugin's commands, low-stakes practice with a fake client, and verification habits. The professor decides when a student takes a real case. The student's next step is to go to the supervising professor, who makes that call.